Question intent and verified landing-page claims are the two bases on which one skill from Automations.app drafts and reviews ad concepts for Quora. Text, image and video concepts all fall within its scope. The skill is part of the Quora Ads Optimizer plugin in the Claude marketplace, where it is named `quora-ads-creative-brief`.